**I assume that with GIS Cloud in Claude I need separate prompts for mapping, analysis and reporting. True?**

Not necessarily. GIS Cloud's Claude marketplace listing includes an example labeled "End to end, in one ask," which reads: "Map last month's bridge inspections, flag anything rated poor, and generate a PDF report with the inspector photos and notes." That single request combines mapping, flagging and report generation. The listing's analysis example also chains two steps: "Find every parcel within 200 meters of the flood zone, then list the ten largest by area." The first step is a distance-based search, and the second ranks the matching parcels by size.